**Header, numbering and limit for a file `view`**

`view` on a file, in the Claude API memory tool, has this recommended result:

```text
Here's the content of {path} with line numbers:
{line_numbers}{tab}{content}
```

The first line of the file is number 1. Every number is right-aligned in a field 6 characters wide, padded with spaces, and a tab separates it from the text. When a file has more than 999,999 lines, your handler should send an error in place of the contents: "File {path} exceeds maximum line limit of 999,999 lines."